Shared read/write between users is the most exciting piece of Claude Cowork's potential, according to Jamf software engineer Nick Benyo. He told Anthropic that most of what Jamf had done so far was read-heavy. The team was exploring a skill that gives engineers a guided template to workshop ideas and walk through feasibility. That skill would then write the output to a persistence layer and use similarity search to connect the engineer with others working on something related.